**Agent ran `rm` on an outdated memory, yet the Console still lists it**

*Self-hosted Claude Managed Agents. Shouldn't removing the file remove the memory?*

Not immediately, and sometimes not at all. With memory stores in self-hosted sandboxes (beta), a local deletion reaches the store only if two things hold. The worker's `memory_sync_deletions` setting must be `"enabled"`, which is the default, and a later sync must confirm that the file is still gone.

Three events upload files but send no deletions: the upload an SDK worker makes when the session goes idle, a graceful worker stop during a session, and stopping the session's work item. If one of those is what followed the `rm`, the memory remains in the store unless an earlier sync had already deleted it.